# What happens to an oversized fetch depends on the file type

When Claude's web fetch tool retrieves something large, the outcome turns on what kind of content the URL serves. Consider a research assistant on the Messages API with this tool definition:

```json
{
  "type": "web_fetch_20250910",
  "name": "web_fetch",
  "max_content_tokens": 100000
}
```

| The URL serves | Rule that applies | Outcome when too large |
|---|---|---|
| Text | `max_content_tokens` | Truncated |
| A PDF | PDF page and size limits for the request | `content_too_large` error |
| Something other than text, HTML or PDF | Estimated fit in the remaining context window | Can be a `content_too_large` error |

**A very long text page.** The tool cuts the text down to the cap, which keeps token usage in check. The cap is approximate, so the input tokens actually used can vary by a small amount.

**A large PDF report.** The cap is no help, because it covers text and not binary content. If adding the file would take the request over the PDF page or size limits, the `web_fetch_tool_result` block reports `content_too_large`. Those limits also count the PDFs and images that are already in the conversation, so dropping ones you no longer need can let the fetch through.

**A ZIP of datasets.** Here the API estimates the size, and the fetch can fail with the same code if the content won't fit in the context window space that is left. The exception is a fetch made from dynamic filtering, where Claude filters content with code first. That feature needs `web_fetch_20260209` or later with Claude 4.6 and later models or Claude Mythos Preview.

In both error cases, the API still responds with status 200, and the error is in the response body.